**A plugin's language server needs a separate install**

Installing a Claude Code plugin that declares a language (LSP) server does not put the server program on the machine. The plugin supplies the connection settings, and the binary has to be on the user's `PATH` already, because that is where Claude Code looks up the name given in `command`. Without the binary, startup fails. To confirm the failure, launch `claude --debug` and look for the log line `LSP server <name> failed to start`.